Singling out one tool for stricter handling takes a name and a policy in the Claude Managed Agents beta. On an `mcp_toolset`, the name is whatever the MCP server reports for that tool; on the agent toolset it is a tool name such as `bash`. In the Python SDK:

```python
agent = client.beta.agents.create(
    name="Coding Assistant",
    model="claude-opus-5-6",
    tools=[
        {
            "type": "agent_toolset_20260401",
            "default_config": {"permission_policy": {"type": "always_allow"}},
            "configs": [
                {"name": "bash", "permission_policy": {"type": "always_ask"}},
            ],
        },
    ],
)
```

The default here could also be `auto`. The array that holds such overrides is `configs`, written `Configs` in C# and Go.